Multiple `memory_store` resources on one Claude Managed Agents session let different slices of memory keep different owners or lifecycles. A memory store (public beta) holds text documents that persist across sessions, and a session takes up to 8. This Python call pairs a read-only shared-reference store with a read-write per-user store:

```python
session = client.beta.sessions.create(
    agent=agent.id,
    environment_id=environment.id,
    resources=[
        {"type": "memory_store", "memory_store_id": shared_store.id, "access": "read_only"},
        {"type": "memory_store", "memory_store_id": user_store.id, "access": "read_write"},
    ],
)
```

Each entry carries its own `access` value.